**Q: What should error `-32021` look like on the wire?**

Your MCP server sends `-32021` when a tool call doesn't declare a file capability that the tool needs under the experimental `io.modelcontextprotocol/files` extension for Claude connectors. Name what is missing in the error's `data.requiredCapabilities`. On a call of MCP revision 2026-07-28, send the error as a JSON body with HTTP status `400`. This example reports a missing `upload` capability and leaves out `jsonrpc` and `id`:

```json
{
  "error": {
    "code": -32021,
    "message": "This app can't send files to this connector, so the tool didn't run.",
    "data": {
      "requiredCapabilities": {
        "extensions": { "io.modelcontextprotocol/files": { "upload": {} } }
      }
    }
  }
}
```

Don't run the tool when you return this error.